"One of our divisions is far ahead with AI, so why is the rest of the company standing still?" A regional vice president asks this after a quarterly review, and the position of Advantage Solutions going into 2026 was much the same.

Anthropic's case study says that Advantage, a North American retail solutions provider, had AI experiments running in pockets with no central owner. One product demo business unit had automated 90% of its scheduling for thousands of daily shifts, but most teams were still experimenting independently.

The cost was diffuse because of scale. Advantage manages roughly 70 million labor hours a year across frontline operations such as in-store product demonstrations, retail merchandising routes and overnight shelf restocking. Tasks taking 20 or 30 minutes per event manager per shift, multiplied across thousands of locations, add up to hours that could go to training, retention and customer-facing work.